**`doctor` and the Agent Proxy's user account**

The `doctor` command of Claude Code's self-hosted Agent Proxy (public beta) includes a login check. In a Kubernetes pod, that check fails unless the container image has an account entry for the user ID that the proxy runs as. The example Dockerfile satisfies this requirement by creating a user named `agent-proxy` with UID 10001, then switching to it:

```dockerfile
RUN useradd --uid 10001 --user-group --create-home --home-dir /var/lib/agent-proxy agent-proxy
USER 10001:10001
```